A bid analyst at a cleaning services company has found six promising Chilean public tenders. He wants to save four in a folder, be reminded about one, and keep the search he just built for next week.

Those tasks fall to `masnet-acciones-y-propuestas`, a skill of the Masnet plugin for Claude. Its purpose is doing things in Masnet on the person's behalf. Its description names the requests it handles: noting something, setting a reminder, marking tenders or saving them in a folder, saving a filter, and undoing an action. He can ask for each of these in plain language. These actions need his authorization, and Masnet's listing says notes, reminders and marks can be undone for 24 hours.